Two scripts in a language-school app upload lesson handouts, and a shared helper labels each handout "permanent" or "temporary". The helper sees the expiry field for permanent handouts from the newer script but finds it missing from responses to the older script.

The difference comes from the beta header of the Claude Files API. With `client.files` and no beta header, a file's `expires_at` field is `None` when the file has no expiry. Requests that send the `files-api-2025-04-14` header get `expires_at` back only when an expiry is set.

Moving the older script to `client.files` without the header, which needs Python SDK 0.124.0 or later, allows one check for every upload:

```python
uploaded = client.files.upload(file=Path("handout.pdf"))
label = "permanent" if uploaded.expires_at is None else "temporary"
```

This handout was uploaded without `expires_in_seconds`, so it is labeled permanent.